**When Zoom Virtual Agent docs and samples use different names**

Samples for Zoom Virtual Agent still carry older terms such as "liveSDK" and `ZMLiveSDKWebviewController`, while the current docs say "Virtual Agent", so integration code needs a rule for handling both. The recommended rule takes semantics from the current docs and maps the legacy symbol names found in the samples. This guidance comes from the versioning and drift reference in the virtual-agent skill of the partner-built Zoom plugin for Claude (anthropics/knowledge-work-plugins).